**Messages API vs. Managed Agents: same mechanism for injecting a system instruction late?**

Same goal, different mechanisms. With the Messages API, on a supported model such as `claude-opus-5-5`, you place a message whose `role` is `"system"` into the `messages` array, at the point where the instruction should start to apply. With Managed Agents, you send a `system.message` event instead, and the instruction covers that turn and every turn after it. Editing the agent's configuration is no substitute for the event, because a Managed Agents agent's own `system` field cannot change during a session. A team that builds on both products therefore needs two code paths: an appended message for the Messages API and an event for Managed Agents.